The design rules of the Claude for Financial Advisors plugin include two limits on what a skill may do. Under the first, every write to an external system pauses for advisor approval: a skill may draft a CRM note, task or client message, but it must stop and ask before anything leaves the session. Under the second, there are no trade recommendations or execution. Skills describe options and surface data, and the advisor decides.